**`left_mouse_down` and `left_mouse_up` versus `left_click_drag`**

`left_mouse_down` presses the left button at a coordinate and keeps it held; `left_mouse_up` lets go at a coordinate. Used as a pair, they form a custom drag in the Claude API's browser use tool, `browser_toolset_20260801`, and each takes `target: CoordinateTarget`. `left_click_drag` packs the gesture into one call with two `CoordinateTarget` inputs: it presses at `from`, drags to `target`, and releases there. None of the three accepts an element reference, and each has an optional `tab_id`. The calls run in your application's browser, where coordinates should be validated because the API doesn't enforce them.